A P-384 elliptic-curve key, 825 days of validity, and `umask 077` describe how `openssl req -x509` makes the certificate that sandboxes trust and the dispatcher (which assigns sandbox pods) serves in self-hosted Claude Managed Agents on Kubernetes. Its subject is `/CN=cma-dispatcher.cma.svc`, with subjectAltName entries `DNS:cma-dispatcher.cma.svc` and `DNS:cma-dispatcher.cma.svc.cluster.local`. These commands load it and delete the local key:

```bash
kubectl -n cma create secret tls cma-dispatcher-tls --cert=tls.crt --key=tls.key --dry-run=client -o yaml | kubectl apply -f - &&
kubectl -n cma create configmap cma-dispatcher-ca --from-file=ca.crt=tls.crt --dry-run=client -o yaml | kubectl apply -f - && rm -f tls.key
```

The results are `cma-dispatcher-tls` and `cma-dispatcher-ca`.